**`connection_locks` in the Linked billing Python refresh sample**

`connection_locks` is a `defaultdict(threading.Lock)` that gives every customer connection its own lock in Anthropic's Python refresh sample for Claude Platform Linked billing (Claude Platform OAuth beta). The refresh function takes the connection's lock before it loads the stored tokens and keeps it until the new tokens are saved. This lock works inside one process only. A deployment that runs several replicas has to provide its own lock that all of them share.

```python
import threading
from collections import defaultdict

connection_locks: defaultdict[str, threading.Lock] = defaultdict(threading.Lock)

# This lock works inside one process only.
with connection_locks[connection_id]:
    tokens = load_tokens(connection_id)  # your secret store read
    # ... refresh, then save the new tokens ...
```